**A session was created, but is the MCP credential valid?**

Successful session creation in Claude Managed Agents does not prove that the attached vault's credentials work. Suppose an agent declares the Linear MCP (Model Context Protocol) server at `https://mcp.linear.app/mcp`, and the vault, which is the store holding its token, contains an invalid credential for that server. The session is still created. To learn about the failed MCP authentication, the application looks at the session's events for `session.error`, which carries a description of the failure.